A graduate student preparing a figure wants five side-by-side cell maps, each shaded by one cleaned-up surface marker. The protein values sit in a matrix, and he must find the right column for each.

The totalVI CITE-seq reference in the scvi-tools skill of Anthropic's Bio-Research plugin looks up each protein's position in `adata.uns["protein_names"]`. It then colors a UMAP, the two-dimensional cell map, by that column of `adata.obsm["protein_denoised"]`, which holds totalVI's background-removed protein values. Each protein gets one subplot:

```python
import matplotlib.pyplot as plt

proteins_to_plot = ["CD3", "CD4", "CD8", "CD19", "CD14"]
fig, axes = plt.subplots(1, len(proteins_to_plot), figsize=(4*len(proteins_to_plot), 4))
for ax, protein in zip(axes, proteins_to_plot):
    idx = adata.uns["protein_names"].index(protein)
    sc.pl.umap(adata, color=adata.obsm["protein_denoised"][:, idx],
               ax=ax, title=protein, show=False)
plt.tight_layout()
```

The example covers CD3, CD4, CD8, CD19 and CD14, with `sc` being scanpy.